The computed-figures rule in Anthropic's Claude for Manufacturing plugin covers negative claims as well as numbers. A statement such as "has no history," "no plan exists" or "not in the file" must cite the exact query or filter that returned nothing. Where the search tool may be incomplete, and the rule notes that SharePoint search under-reports, a skill is told to enumerate the folder instead, or to say "not found by search" rather than "does not exist."